`client.messages.create()` replaces `client.completions.create()`, which version 1.x of the `anthropic` Python SDK removed. Each ported call needs a decision about its `model` value. A model that is still served is left as it is. A model that is no longer served can be swapped for `claude-opus-5-6`, which gets the code running. After such a swap, the prompt deserves an audit and validation against the new model, since it was written in the completions era.

```python
message = client.messages.create(
    model="claude-opus-5-6",
    max_tokens=256,
    messages=[{"role": "user", "content": "Why is the sky blue?"}],
)
```